**Installed the Orshot plugin for Claude. That's the whole setup, right? Nothing else to add?**

Not quite. The Orshot plugin works together with the Orshot connector, whose address is `https://mcp.orshot.com/mcp`. Its Claude marketplace listing asks for two more steps: add that connector, then sign in. With both done, the skills in the plugin can design, render and post.

Those three actions are how the plugin does its job, which is making videos, social posts, carousels, ads and PDFs from Orshot templates and then posting and scheduling them. Setup therefore has two parts, the Orshot plugin itself and a signed-in Orshot connector at `https://mcp.orshot.com/mcp`.